**Decision guide: how Rising Academies chose a delivery channel**

Rising Academies offers two Claude-based tools in Sub-Saharan Africa: Rori, a math tutor for students, and Tari, a support tool for teachers. Anthropic's customer case study records the constraints behind their format, which can be read as a series of choices.

**Laptop or phone?** Rising Academies noted that conventional edtech needing laptops and reliable high-speed internet reaches less than 5% of students in its service regions. It built for basic smartphones. Chief Technology Officer Shabnam Aggarwal said the approach "meets families where they are, using technology that's already integrated into their daily lives while superpowering it with AI."

**Downloaded app or WhatsApp?** According to Product Manager Owen Henkel, many phone users can't get into app stores without credit cards or formal banking, and WhatsApp is the region's main communication platform. Both tools therefore run on WhatsApp, with no download or banking access needed.

**Video or text?** Henkel observed that in many regions where the organization works, people typically buy mobile data in small amounts, "perhaps one gigabyte for a dollar." Text conversations use significantly less data than video, and video would be cost-prohibitive on pay-as-you-go plans. The tools are text-based for that reason.

**Which barriers were left for later?** The organization's planned innovations included voice interfaces to eliminate reading constraints, support for indigenous languages, and visual classroom analysis, in which photos of classroom activity are uploaded. Henkel said of the language plans, "The teacher could speak in their native language but receive answers in English." All three were described as future work.